Atlassian put Claude behind the workloads where the cost of a wrong answer is highest, according to Anthropic's case study on the company. For Atlassian's reasoning tiers, Claude stood out for consistent instruction-following, strong long-context handling and dependable tool orchestration. Head of AI Sherif Mansour, speaking of the Claude models without naming a version, said: "The Claude models are better at following complex instructions consistently and handling larger amounts of context without losing important details, especially where quality and trust matter a lot."